**Q: What files does `build-agent` actually produce? Some special format for custom skills?**

There is no separate format. The `build-agent` skill in Anthropic's Small Business plugin, which turns an owner's repeated manual task into a reusable skill, tells Claude to produce a real skill in the same shape as everything else in the plugin. That means a `SKILL.md` file with frontmatter, the header block that holds fields such as the skill's name and description, followed by numbered steps. A `reference/` folder is added only if the amount of detail warrants it, so a simple routine may need nothing beyond the `SKILL.md`.